A bike-shop inventory agent is supposed to check stock and draft a reorder, yet it often quits halfway. Its loop exits on any reply whose stop reason isn't a normal finish and marks the job as failed.

Two values of the Claude API's `stop_reason` field signal unfinished work, and neither is a failure. `tool_use` means Claude wants to call a tool: the application executes it and continues the conversation. `pause_turn`, seen in agentic flows, means the model paused and can be resumed. A TypeScript loop should separate these from `end_turn`, the natural finish:

```typescript
switch (response.stop_reason) {
  case "tool_use":
    // execute the requested tool, then continue
    break;
  case "pause_turn":
    // the model paused; resume it
    break;
  case "end_turn":
    // finished naturally
    break;
}
```

Other values need different treatment; on `schema_enforcement_failed`, for instance, no tools should run.